**Q: I'm new to our monitoring setup and can't write the queries yet. A coworker said Grafana's assistant will write them if I just ask in plain words. Is that true?**

Your coworker is right. As Anthropic's guide "Building effective AI agents" describes it, Grafana uses Claude to power an intelligent assistant for exploring observability data through natural language. You can ask something like "What's the request latency for my checkout service?" and Claude automatically finds the relevant metrics and constructs the appropriate queries in the PromQL and LogQL query languages. The guide says the assistant serves teams at every skill level, from CTOs to junior engineers.